Sample code copied last night fails on a build server at a company that sells warehouse-inventory software. The script is supposed to fetch the list of customers who qualify for Anthropic's safeguards program, and the server's dependencies were pinned months ago.

The program is Enterprise Frontier Safeguards (EFS), which a company building on Claude Platform can offer to its own customers. Troubleshooting EFS begins with a version check: confirm that the project uses the latest version of the client SDK, or of the `ant` CLI if the work happens on the command line. The samples for the eligibility list and the samples for marking a customer as eligible both need the latest version. The developer should update the pinned dependency, run the script again, and only then look at credentials, roles or terms as possible causes.